A text adventure game runs for hundreds of turns and shrinks its history periodically. The second time it does so, the developer stacks the new summary on top of the old one, and the Claude API answers with a 400.

The game uses on-demand compaction (beta `compact-2026-09-04`), where each summary is a signed `compaction` block. Any request holding more than one such block is rejected with a 400. The correct cycle is:

1. Keep the current block at the start of `messages` on every request after adopting it.
2. When the history needs shrinking again, send `"compaction": {"type": "summarize"}` on a request that starts with that current block.
3. Once the new block arrives, send only the newest block from then on, in first position.

Each of these requests carries the `compact-2026-09-04` beta header, since each includes a block.